**Choosing a first agent project at a startup**

Anthropic's article "Building AI agents for startups," published November 3, 2025, describes AI agents as systems that can manage business processes autonomously, with human-in-the-loop oversight, unlike traditional AI tools that need constant human direction. It offers two tests for where a startup should deploy its first agent.

The first test concerns risk. Anthropic suggests beginning in areas where human oversight already exists and where imperfect automation won't create major problems. In such areas an agent can cut the workload immediately while people check its results.

The second test concerns value. Startups that get early wins, the article says, follow a consistent pattern: they choose one high-impact problem where automation would free up their most stretched resource. Its examples are candidate screening that consumes founder time, support requests that pile up, and lead qualification that keeps sales teams away from real prospects.

Anthropic also treats these starter deployments as a way for the team to learn. Without mission-critical pressure, the team finds out how agents work, where they struggle and how to integrate them effectively. That knowledge is the foundation for more ambitious applications, where getting things right matters more and oversight is harder.

Some of the lessons are specific to the company. According to the article, first deployments show a startup how its data integrates with agents, what prompting works for its use cases and how its workflows need to adapt. Anthropic says these insights become the playbook for scaling.